**Redaction and Claude Tag bundle rules that compare values**

Redaction in Claude Code's self-hosted Agent Proxy replaces each listed header or query value with `redacted-by-agent-proxy` in the check sent to Anthropic. That changes how rules in your Claude Tag bundles behave: a rule that blocks requests by comparing the redacted value stops matching, so it no longer blocks them. Review your bundle rules before adding a name to `SELF_HOSTED_AGENT_PROXY_REDACT_HEADERS` or `SELF_HOSTED_AGENT_PROXY_REDACT_QUERY_KEYS`, and don't redact a value that a rule compares.